**A path in `allowRead` can still trigger a prompt or block**

Listing a path in `allowRead` does not guarantee that a sandboxed shell command naming it runs unprompted in Claude Code. If the path also falls under a `Read` or `Edit` deny rule, for example `Read(~/.aws/**)`, some commands that mention it can be questioned or blocked. This happens even with auto-allow on, the Bash sandboxing mode in which most sandboxed Bash commands are approved automatically. The behavior requires Claude Code v2.1.345 or later.